**Coming from Python: what does the Go constructor expect?**

*In Python I just call `AnthropicGoogleCloud()` with nothing inside. What goes in and what comes out of the Go equivalent?*

For Claude Models on Google Cloud (Anthropic managed), Go's constructor is `googlecloud.NewClient`. Two arguments go in: a context and a `googlecloud.ClientConfig`, which can be empty. Two values come out: a `*googlecloud.Client` and an error.

```go
client, err := googlecloud.NewClient(ctx, googlecloud.ClientConfig{})
if err != nil {
	return err
}
```

Unlike the Python one-liner, the Go call has an error to check before you use `client`. The `googlecloud` package is imported from `github.com/anthropics/anthropic-sdk-go/v2/googlecloud`, or from `github.com/anthropics/anthropic-sdk-go/googlecloud` (v1.83.0 or later) in a project on the bare module path. The client is in beta.